**Is there an official way to work with Supabase from Claude Code, or do I have to wire something up myself?**

There is an official one. The Claude plugin marketplace lists a plugin called Supabase, described as the official Supabase plugin for Claude Code. It packages two things together: a set of Supabase skills, and MCP access to Supabase. According to the listing, that bundle covers five areas: project management, database work, auth, storage, and Postgres best practices. For someone building on Supabase, this means the skills and the MCP access come in one plugin, and that plugin's scope extends past the database to authentication, storage and the management of projects themselves.